**MCP App sandbox in MCP Inspector v2**

An MCP App runs in a frame that MCP Inspector v2 holds to a policy built from the CSP (Content Security Policy) grants the app was approved for. If the frame starts to navigate away from the document the host loaded, the Inspector closes the relay, removes the frame and says why. Tool calls from the app are filtered too. A `tools/call` is refused with JSON-RPC error `-32602`, before reaching the server, when the server does not list that tool or when the tool's `_meta.ui.visibility` excludes `"app"`.